**Does the Claude API run both of its checks on every thinking block I replay?**

No, they run in sequence. The model check comes first and asks whether the model now reading the block can read blocks from the model that produced it. The prefix check, which asks whether the conversation before the block is unchanged, applies only to blocks that pass. Suppose that a single request moves a Claude Fable 5.1 conversation down to an older model that cannot read its thinking and also edits earlier content. The blocks are dropped at the model check and never prefix-judged, so the only report is `model_binding_mismatch`. That holds even when `prefix_mismatch_behavior` is `"error"`: the request returns 200, although the edit is still in the history.